**Q: Our finance lead asked whether there's any record of when the way we pay invoices got switched, say from being charged automatically to being sent an invoice. Is that logged somewhere?**

It is. The activity feed of the Claude Compliance API (`GET /v1/compliance/activities`) records an `invoice_collection_method_updated` activity when the invoice collection method changes. Its `new_collection_method` field names the method now in effect, with example values `charge_automatically` and `send_invoice`. That field is optional and can be null, so it may not be filled in. The `actor` on the activity shows who or what made the change, and the optional `created_at` shows when. To fetch only these events:

```
GET /v1/compliance/activities?activity_types[]=invoice_collection_method_updated
```